A farm weather service is shutting down a misbehaving forecast agent when a teammate mentions that the radar provider's key appeared in a file the agent wrote. The developer's plan was to cut Google Cloud access and consider both problems handled.

On Claude Models on Google Cloud (Anthropic managed), cutting that access does not stop a running Claude Managed Agents (beta) session. Follow the stop steps instead, which include the key:

1. Send `user.interrupt` by itself.
2. If the agent is scheduled, pause its deployment.
3. Rotate the possibly exposed key at the service that issued it, here the radar provider.
4. If workflow runs are open, send a `user.message` asking the agent to stop them.
5. Wait for `idle`, then archive the session to keep its history.

An interrupt does not undo anything the agent already did or sent, so a key that might be exposed still needs rotating.